A front-end engineer named Devon works on a manual-lookup page for field technicians. His backend can already prepare a long equipment manual for Claude ahead of time, but he triggers that step once the technician has typed twenty characters. People with short questions submit almost immediately afterward and still wait.

The trigger should move earlier. In speculative prompt caching, a Claude Cookbook pattern where a 1-token request loads a large context into the prompt cache before the question arrives, the recommended practice is to start warming as early as possible, for example when a user focuses an input field. Warming runs in parallel with user input, so Devon fires the `max_tokens=1` request the moment the technician clicks into the question box, which lets the whole typing period overlap with cache creation.